# Exercise with solution: switching one session to fast mode

**Setup.** In Claude Managed Agents, an agent stores its model settings in a `model` object, and a session may override that object at creation. This agent was created with:

```json
{"id": "claude-opus-5-6", "effort": "high"}
```

For one quick job, a developer starts a session with this override:

```json
{"id": "claude-opus-5-5", "speed": "fast"}
```

**Questions**

1. What does `"speed": "fast"` do, and under what condition?
2. At what effort level does the session run?
3. How could the developer choose the level, and what might go wrong?
4. The agent's create response showed more `model` fields than were sent. Why?

**Solution**

1. It selects fast mode. The setting is only for a model that has fast mode.
2. The session runs at the default effort level of `claude-opus-5-5`. The agent's `high` plays no part, because the override replaces the agent's `model` object in full and contains no `effort`.
3. The level has to be written inside the override:

   ```json
   {"id": "claude-opus-5-5", "speed": "fast", "effort": "high"}
   ```

   If the model named in the override doesn't support the requested level, the request comes back with a 400 error.
4. When an agent is created or updated with only part of the `model` object, the response supplies default values for the omitted fields. An update that leaves `id` unchanged and omits `effort` is the exception, as it keeps the stored level. A session override has no such exception: omitting `effort` there always means the model's default.